**I'm seeing "cannot be used as an advisor in a request that uses async tools." Can I just delete the advisor tool mid-conversation?**

You can, but it carries some risk. The Claude Messages API returns this 400 error when the request uses async tools (the wait tool, a running result, or a late result) and the model set in the advisor tool's `model` field doesn't support them. There are two fixes: point `model` at an advisor model that supports async tools, or take the advisor tool out of `tools`.

If `messages` contain thinking blocks, both changes can fail the prefix check that applies to preserved thinking. Removal also has its own conditions, so read the advisor tool's guidance on multi-turn conversations before you edit anything.